A support ticket router for a furniture retailer depends on Claude handing every incoming message to a function. The developer's code has no path for a plain-text reply, and he has been adding ever louder instructions to the prompt to prevent one.

The Claude API offers forced tool use, which makes Claude call a tool even when it could answer directly. It is turned on through the type of the `tool_choice` parameter. With `{"type": "tool", "name": "send_email"}`, Claude calls the one tool named. With `{"type": "any"}`, Claude must call a tool but picks which. The router has several destinations, so `any` fits.

The model matters. Claude Opus 5 accepts forced tool use. Claude Fable 5.2 and 5.1, Claude Mythos 5.2 and 5.1, Claude Opus 5.6 and 5.5, and Claude Sonnet 5.6 and 5.5 return a 400 error for both types.